**Q: I like descriptive folder names, so I called my eval variant directory `shorter-prompt`. Will the claude-api skill's full report viewer pick it up?**

It won't, and you get no warning. The full viewer, built by `build-report.mjs`, silently skips any variant directory not named `baseline` or `v<N>`, such as `v1` or `v2`. The symptom is the count in the report header: after running baseline plus `shorter-prompt`, it would say "1 variant". Rename the directory to something like `v1`, then rebuild the report from `.claude/hillclimb/<flow>/`. Because the skip is silent, compare the header's variant count with the number of variants you ran each time you open a freshly built `report.html`.